Seeing some thinking on a hard problem after requesting a low setting is expected on Claude Platform. The setting reduces the amount of thinking compared with higher levels but enforces no fixed count of tokens, because it is a behavioral signal and not a strict budget. The setting in question is the effort parameter, which governs how many tokens Claude spends responding. It is also the recommended control for thinking depth on any model that offers adaptive thinking.